**If I have Claude compare a couple of our Benchling studies, do I just get a paragraph back, or something more structured?**

Expect something structured. With the Benchling connector in place, a study comparison from Claude can start with an overview of each study, listing its study ID, duration, animal model, and principal investigator. It can then give a key differences table, followed by a written explanation of how the studies differ, covering points like dosing strategy or strategic purpose. Shared elements, such as a common formulation or the same analytical methods, can get their own part. The comparison can also list the key notebook entries for each study and end with a conclusion. To get the table and the notebook links, ask for them in your prompt.